**Which plans get Claude's in-line charts and diagrams? And does Cowork have them?**

At the announcement on March 12, 2026, Anthropic said that Claude's in-line interactive charts, diagrams and visualizations, released in beta in Claude's chat conversations, were available on all plan types. Claude Cowork came later: an update dated April 22, 2026 said the feature was also available in Claude Cowork on all paid plans. The two conditions differ, since the March statement covered all plan types while the April update on Claude Cowork specified paid plans.